An alert for `unauthorized_client` fires on a food-truck preorder app, and the runbook entry is blank. Customers log in with their Claude accounts through signing in with Claude, a beta feature whose behavior can change. The entry needs three branches, chosen by which call failed.

1. **Code exchange, with Offline access turned off.** The person approved a request with the `offline_access` scope, and the setting was then switched off on the app's **Permissions** tab. Turn **Offline access** back on. The refusal doesn't use up the authorization code, so send it again before it expires.
2. **Code exchange, any other cause.** Contact your Anthropic account team.
3. **Revocation endpoint.** A public client, one that sends no client assertion, sent `connection_id` or `user_profile_id`. Send `token` instead.

Recording the failing call beside the error in the alert tells the responder which branch applies.